**List User Activity** is an endpoint in the analytics section of Anthropic's beta organization API, documented under Users. It is called with the HTTP method GET at this path:

```
GET /v1/organizations/analytics/users
```

The endpoint returns per-user activity for a given day, so its results are broken out by individual user. Results are delivered with cursor-based pagination, a scheme in which a long result set is read one page at a time and a cursor marks the position from which the next page continues.